Turning a feature off does not remove its parser from the attack surface if the program parses or verifies the input before confirming that the input type is enabled. In that ordering, whatever the parser touches stays exposed to an attacker. The Claude Security plugin's Default Attack Surface Reduction stage names this pattern parse-before-check and lists it among the candidate patterns for code that is reachable by default but unused.